By default, an aws-chunked streaming upload from a sandboxed Claude Code command fails at the sandbox proxy if it was signed with a masked placeholder key. To have the request travel on to AWS, so the rejection the tool gets comes from AWS rather than the proxy, add this to a user or managed settings.json:

```json
{"sandbox": {"credentials": {"sigv4": {"streaming": "passthrough"}}}}
```

The upload still carries the placeholder signature. The setting responsible is `sandbox.credentials.sigv4`, and its `presigned` and `sigv4a` keys stay at `"deny"` here.